**`group`, `include_inherited` and `source` on rate limits (Anthropic TypeScript SDK)**

`group`, which comes with a `display_name`, was added to rate limits in version 0.127.0 (2026-09-18) of the Anthropic TypeScript SDK, and the same version deprecated `group_type`. `include_inherited` and `source` followed in version 0.129.0 (2026-09-28), where they were added specifically to workspace rate limits.